Darius manages billing reports for a digital agency that keeps a separate Claude workspace per client. His PHP script downloads the complete workspace list, throws away all but the five entries it needs, and treats the default workspace as a hard-coded special case.

Two options for listing workspaces in the Anthropic PHP SDK address this. The `include_default` parameter arrived in version 0.55.0 on 2026-10-06 and concerns whether the default workspace is included in the list. The `ids` filter came in version 1.5.0 on 2026-11-04 and narrows the list by workspace ID.

On any release from 0.55.0 onward, Darius can pass `include_default` when he lists workspaces. To hand his five IDs to the request through `ids` and drop the filtering loop, he has to be on 1.5.0 or later.